When Claude Code is pointed at an organization's LLM gateway with `ANTHROPIC_BASE_URL`, declaring a model's supported features through environment variables has no effect, so it isn't a fix for a `400` error about `thinking` or `adaptive` on that setup. Such declarations count only under a provider configuration like `CLAUDE_CODE_USE_VERTEX` or `CLAUDE_CODE_USE_BEDROCK`. The settings subject to this limit are the model configuration capability variables, among them `ANTHROPIC_DEFAULT_OPUS_MODEL_SUPPORTED_CAPABILITIES`.